Having many Skills available in Claude doesn't overwhelm its context, even when some of them carry large reference files. Consider a design Skill whose catalog holds 400+ techniques: the catalog remains unloaded until the moment Claude has to pick techniques to address a particular weakness. Claude scans each Skill's description first and brings in instructions and references only as the task requires them, an approach named progressive disclosure.